**Which header lines survive packaging**

A technical writer named Tomás keeps his house-style instructions in a `SKILL.md` file and now wants to bundle it for colleagues who don't work in a terminal. He is unsure which of the settings in the frontmatter, the header at the top of the file, can stay.

The Agent Skills spec decides this. Three paths accept only its six fields: claude.ai skill uploads, the Skills API, and packaging with `package_skill.py` from the anthropics/skills repository. The six are:

- `name`
- `description`
- `license`
- `compatibility`
- `metadata`
- `allowed-tools`

Tomás deletes the Claude Code-only fields he had added, `model` and `when_to_use`, and folds his trigger phrases into `description`. Leaving either extra field in place would make packaging or upload fail with an error, because these paths don't ignore unknown keys.